**Three model families, three patterns of effort support in the cloud**

The effort parameter lets a developer trade the thoroughness of Claude's responses against token use. Each cloud platform lists the models for which effort is available, separately for the Messages API and, on some platforms, for Managed Agents. Reading those lists by model family shows three distinct shapes.

*Claude Haiku is uniform.* One Haiku model has effort, Claude Haiku 5.5, and no cloud platform leaves it out. It is in every Messages API list and in every Managed Agents list.

*Claude Fable is nearly uniform.* Claude Fable 5.1 and Claude Fable 5 appear on each platform and API with a single exception, Microsoft Foundry (hosted on Azure). Claude Fable 5.2 has that gap and one more: the Messages API on Amazon Bedrock omits it.

*Claude Mythos is uneven.* Claude Platform on AWS and Microsoft Foundry (hosted on Azure) name no Mythos model at all. The full trio of Claude Mythos 5.2, Claude Mythos 5.1 and Claude Mythos 5 is found on Claude Models on Google Cloud, in both the Anthropic managed and Google managed offerings, and on Microsoft Foundry (hosted on Anthropic). The Bedrock lists each carry two of the three:

| List | Mythos models with effort |
| --- | --- |
| Amazon Bedrock, Messages API | Claude Mythos 5.1, Claude Mythos 5 |
| Amazon Bedrock, Managed Agents | Claude Mythos 5.2, Claude Mythos 5.1 |
| Amazon Bedrock (bedrock-runtime), Messages API | Claude Mythos 5.2, Claude Mythos 5.1 |

Claude Mythos 5.1 is the only Mythos model common to all three Bedrock rows.